A smart-home voice assistant preloads its long instructions at boot with a dummy "ping" message, yet the first spoken command is still slow. The developer had marked the "ping" itself for caching.

In a Claude API pre-warm (a `max_tokens: 0` request that writes the prompt cache early), the `cache_control` marker belongs on the last block shared with the real request: the system prompt or the tool definitions. The placeholder user message is not shared, so marking it is wrong. Top-level automatic caching is also wrong here, since it would key the cache to the placeholder. Any non-whitespace string works as the placeholder; it is read during prefill (input processing) but never answered. Tools render before the system prompt, so marking the last system block caches both.

```json
"system": [
  {"type": "text", "text": "<device instructions>", "cache_control": {"type": "ephemeral"}}
],
"messages": [{"role": "user", "content": "ping"}]
```